**Q: Once my MCP client has answered a task's questions, is it finished with that task? I figured the result would come back in reply to my answer.**

The client still has to watch the task. SEP-2663, the MCP Tasks Extension proposal created 2026-04-27, describes two steps. First, a client that sees `status: "input_required"` in a `tasks/get` response or a `notifications/tasks` notification SHOULD fulfill the outstanding `inputRequests` by sending one or more `tasks/update` requests with the corresponding `inputResponses`. Second, it SHOULD continue observing the task, by polling `tasks/get` or through `notifications/tasks`, until the task reaches a terminal state.

The reply to `tasks/update` is only an empty acknowledgement. The final result appears in the `result` field of a task whose status is `completed`. The proposal records the design as accepted, and the current MCP specification governs later changes.